**Internal help thread: "We're approved, but where are the EFS terms?"**

**Noor (platform admin):** Our Claude Platform application for Enterprise Frontier Safeguards (EFS, still in beta) came back as **You're approved** with a **Set up organizations** button. I expected **Finish setup**.

**Ilya (engineering lead):** There are four outcomes. **Approved** with **Finish setup** sends you on to setup. **Setup isn't open for this organization yet** is an approval where that one organization can't accept the terms, so you contact support. **Not eligible yet** means no approval, or one that ended. Ours means the EFS terms aren't open to the company, and the move for EFS is **Contact support**.

**Noor:** Did we get nothing, then?

**Ilya:** Our internal organization has Legacy zero data retention (Legacy ZDR). Where that applies, the setup step can still give us the data retention exemption, which allows supported Covered Models, the ones that require retention, under Legacy ZDR.

**Noor:** While waiting I enabled 30-day retention on one workspace, since Covered Models work only with retention until there's an exemption.

**Ilya:** Anthropic keeps retaining that workspace's prompts and responses until you change the setting on the Console's Data retention page, https://platform.claude.com/data-controls/retention. Approval left it on.

**Noor:** And our invoice sorter? Customers use it but never prompt the model.

**Ilya:** It's still **Customer use**, outside the exemption. We have no promptable offering, meaning no product where outsiders prompt the model for open-ended responses. A company like that either accepts the separate terms in the Verification Portal or asks its account team or support for the same access without terms. Companies with a promptable offering can't take the second route. Settle it before setup, because we can't undo **Customer use** ourselves.